**I listed a Managed Agents session's files through `client.Beta.Files` in Go. How do I get the bytes of one of them?**

Switch namespaces for the download. In the Anthropic Go SDK, the listing for a Managed Agents session (beta) goes through `client.Beta.Files`, while the content is fetched with `client.Files.Download`. Given `f`, an entry from the listing whose `Downloadable` field is true:

```go
resp, err := client.Files.Download(ctx, f.ID, anthropic.FileDownloadParams{})
if err != nil {
    panic(err)
}
data, err := io.ReadAll(resp.Body)
resp.Body.Close()
if err != nil {
    panic(err)
}
```

The call takes the file ID and an empty `anthropic.FileDownloadParams{}`. Its response has a body that you read with `io.ReadAll` and then close with `resp.Body.Close()`. Closing before the error check means the body is released even when the read fails.